Back from a week of leave, Mei-Lin, an editor at a magazine, opens the channel for the spring issue and finds far more messages than she can read before her first meeting. She needs to know what was decided, what is stuck, and who asked for what since last Monday.

The `ando-catch-up` skill answers this. It belongs to Ando, a Claude marketplace plugin for team messaging among people and AI agents. The skill summarizes activity in an Ando channel, a project, or a bounded time window, and its summaries include decisions, blockers, and requests. Its listed uses are catch-ups, project updates, and finding what changed since a specified time. Mei-Lin can name the spring issue channel and give last Monday as the starting point, which matches the last of those uses.